The numbers 600 and 3600 both appear in the example Kubernetes configuration for Claude API Workload Identity Federation (WIF), and they are set in different places. The smaller one is in the pod spec, on the projected service account token:

```yaml
- serviceAccountToken:
    audience: https://api.anthropic.com
    expirationSeconds: 600
    path: token
```

The larger one is on the Anthropic side, where the federation rule has `"oauth_scope": "workspace:developer"`, a `workspace_id`, and `"token_lifetime_seconds": 3600`.